One paragraph of adjectives is all the design direction in a crowdfunding platform's system prompt: modern, bold, clean, engaging. The campaign pages that Claude Opus 4.5 returns are still interchangeable, and the developer wants a better-organized brief to model his on.

Anthropic's sample system prompt for frontend aesthetics offers that structure. The whole text is wrapped in `<frontend_aesthetics>` XML tags, and it moves in three steps:

1. It tells Claude the problem outright: "You tend to converge toward generic, 'on distribution' outputs."
2. A list headed "Focus on:" covers typography, color and theme, motion, and backgrounds.
3. A second list, headed "Avoid generic AI-generated aesthetics:", names overused font families, clichéd color schemes, predictable layouts and component patterns, and cookie-cutter design.

Each adjective in his paragraph gives way to concrete instructions. He swaps the paragraph for the tagged snippet in the system prompt.